A most recent signal older than 90 days earns a flag in a Common Room prospect list, and so does thin data. A field that the query didn't return is marked "—", because the list contains nothing beyond what came back. Alphabetical order is avoided in favor of signal strength or fit score, wherever those are available. Claude receives these presentation instructions from the prospect skill in the partner-built Common Room plugin.